**We're setting up Claude Enterprise, and our admin handed a few setup tasks to colleagues. Can I see those handoffs through the API?**

Yes. The Compliance API activity feed, `GET /v1/compliance/activities`, records `admin_setup_checklist_step_delegated` when a step of the Claude Enterprise admin setup checklist is delegated to a teammate. The teammate can be an organization member or an email address that has not joined the organization yet.

The `step` string names the checklist step, for example `enable_sso` or `verify_domain`. A new delegation replaces any earlier delegation of the same step, so if `verify_domain` was handed to one colleague and then to another, the later delegation supersedes the first.